**Polling `client.beta.sessions.events.list` for synced outputs (Python)**

`client.beta.sessions.events.list` in the Python SDK can show whether a self-hosted Claude Managed Agents server has copied a turn's outputs. After the turn ends, point the client at your server and repeat the request until it returns the preview event `session.files_synced` instead of the last tool result. The SDK has no type for that event.

```python
client = Anthropic()
session_id = os.environ["SESSION_ID"]
betas = ["managed-agents-2026-04-01", "self-hosted-files-2026-12-09"]
event_types: list = ["user.tool_result", "session.files_synced"]

# Every 5 seconds, up to 60 times
for _ in range(60):
    events = client.beta.sessions.events.list(
        session_id, types=event_types, order="desc", limit=1, betas=betas
    )
    if events.data and events.data[0].type == "session.files_synced":
        print("Files synced")
        break
    time.sleep(5)
```